Homebrewers want their iPhone app's assistant to read the fermentation log stored on the phone and also look up hop varieties online. The developer assumed both abilities would be registered in one list.

They belong in different places in Claude for Foundation Models, the beta Swift package that connects Claude to Apple's Foundation Models framework on iOS, macOS, visionOS and watchOS 27 (beta). A client-side tool is the app's own type conforming to `Tool`. It goes in the `tools:` array of `LanguageModelSession`, and the framework runs it on the device when Claude calls it. Server tools (web search, web fetch and code execution) go in `serverTools:` on `ClaudeLanguageModel`. They run on Anthropic's infrastructure within a single round trip, leaving nothing for the device to call.

```swift
let model = ClaudeLanguageModel(
  name: .sonnet5,
  auth: auth,
  serverTools: [.webSearch(maxUses: 5)]
)
let session = LanguageModelSession(model: model, tools: [ReadFermentationLogTool()])
```